**End-state checks in a disposable workspace**

An end-state check scores a Claude agent that acts on an environment by examining the environment after the task, not the transcript of the run. The task executes in a disposable workspace, and code then scores what remains:

- tests pass
- the diff applies cleanly
- expected files, rows or values are present
- nothing off-limits was touched
- step and tool-call counts are within budget